Tool runners and environment workers for Claude Managed Agents (beta), from Python SDK 2.16.0, TypeScript SDK 1.16.0 and Go SDK 2.17.0 onward, act on each custom tool call's outcome but do not make approval decisions. When `evaluated_permission` is `ask`, your application sends the `user.tool_confirmation` event. This Python example denies a call and explains why:

```python
client.beta.sessions.events.send(
    "sesn_011CZkZAtmR3yMPDzynEDxu7",
    events=[
        {
            "type": "user.tool_confirmation",
            "tool_use_id": "sevt_011CZkZcNqT9bT4Xuw6Zr3Mo",
            "result": "deny",
            "deny_message": "Do not create issues in the production project. Use the staging project.",
        },
    ],
)
```